**Telling two EKS pod tokens apart by audience**

Audience distinguishes the two tokens in an EKS pod that calls both AWS and the Claude API. The one for Workload Identity Federation with Anthropic has `audience: https://api.anthropic.com`, and you project it yourself at its own path. The other carries `aud: sts.amazonaws.com` and exists for assuming an AWS role and calling AWS APIs, so keep it out of the Anthropic exchange. The EKS pod identity webhook adds it automatically when the ServiceAccount has the `eks.amazonaws.com/role-arn` annotation. This is the IRSA (IAM roles for service accounts) token, located through `AWS_WEB_IDENTITY_TOKEN_FILE`.